The Domain Reference File Template is a file in the data-context-extractor skill, part of Anthropic's Data Analyst plugin. It lives in the GitHub repository anthropics/knowledge-work-plugins at `data/skills/data-context-extractor/references/domain-template.md`. Its opening instruction reads: "Use this template when creating reference files for specific data domains (e.g., revenue, users, marketing)." A data domain here is one subject area of a company's data, and the file produced from the template collects that area's tables, metrics and query patterns.